Amara inherited a repository with `.claude/commands/deploy.md`, a single Markdown file that her team runs in Claude Code as `/deploy`. She wonders whether it's obsolete, and she also wants to ship a helper script alongside it.

The file is Claude Code's older command format, and it still works. It supports the same frontmatter (the YAML settings between `---` markers) as a skill, with two exceptions: `name` and `paths`. A skill, which is a folder containing `SKILL.md`, is preferred for new work because it also supports supporting files such as scripts. Since Amara needs a second file, she should convert the command:

```bash
mkdir -p .claude/skills/deploy
mv .claude/commands/deploy.md .claude/skills/deploy/SKILL.md
```

The folder name becomes the command, so the team still types `/deploy`, and the script can sit in the new folder.